An operations manager at a small design studio has customized NotePlan heavily: add-ons that extend it, a look she prefers, and reusable outlines for weekly meetings. Before connecting the app to Claude, she asks whether the connection touches those customizations or only the text of her notes.

According to its listing in the Claude marketplace, the Noteplan MCP server, which offers tools for interacting with the NotePlan app on macOS, can "Control plugins, themes, and templates." Those three words map onto her three concerns. The add-ons are NotePlan's plugins, the look is its theme, and the meeting outlines are its templates. The server's reach, as the listing describes it, therefore extends past notes and tasks to these parts of the app. Two of the tools named in the listing carry matching names, `noteplan_plugins` and `noteplan_themes`.